**Q: I found a file called `clips.md` in the Zoom plugin for Claude. Did someone write that endpoint list by hand?**

No. The file sits at `partner-built/zoom-plugin/skills/rest-api/references/clips.md` in the anthropics/knowledge-work-plugins GitHub repository, inside the rest-api skill of the partner-built Zoom plugin for Claude. It describes itself as the authoritative endpoint inventory for Zoom Clips, and it mirrors the official Zoom API Hub OpenAPI document for that product area. OpenAPI is a machine-readable format for describing an API, and such a document lists its endpoints in a `paths` object. The HTTP methods and paths in `clips.md` were generated from the `paths` object of the official Zoom API Hub document.